Legacy workspace API keys on Claude Platform have no identity attached. A key of this type acts as no one, works in the workspace where it was created, and stops working when that workspace is archived. New integrations should use one of the other two Developer API key types, a personal key or a service account key. Each of those is tied to an identity and doesn't outlive the person or service account that owns it.